**Removing one or many members from a user's Zoom Team Chat channel**

Removing a single member at the account level of the Zoom Team Chat API takes a DELETE on `/chat/users/{userId}/channels/{channelId}/members/{identifier}`, operation `removeAChannelMember`. Without the `{identifier}` segment, DELETE removes members in a batch (`batchRemoveUserChannelMembers`). That shorter path also invites members with POST (`inviteChannelMembers`) and lists them with GET (`listChannelMembers`):

```
/chat/users/{userId}/channels/{channelId}/members
```

The Team Chat reference of the Zoom plugin in anthropics/knowledge-work-plugins groups these four operations under the tag Chat Channels (Account-level).